Asking an owner to re-explain a report they already defined is described as the fastest way to make a reporting skill feel broken. So when a request names a known report, or takes the form "run the weekly one" or "same report as last time," the questions are skipped and data collection begins. Existing definitions are found in two places: `reference/saved_reports.md`, and a `report-definitions.md` file in the working directory, used when the skill folder can't be written to. Checking both is the first step of report-builder, a skill in Anthropic's Small Business plugin.